**Q: I've avoided the 1-hour prompt cache because its writes are pricier. How could it lower the bill for a Claude Opus 5.6 agent?**

You're right about the writes: they cost more than writes to the default 5-minute cache. Total task cost can still fall. In Anthropic's testing with Claude Opus 5.6, tasks that involved long commands cost about 20–25 percent less with the 1-hour cache.

The default cache can expire while a long command or test is running, and the 1-hour duration is meant for commands that take longer than 5 minutes. That 20–25 percent figure describes tasks with long commands only. For other workloads the higher write cost still applies, so pick the duration that fits how long your commands run.